A single MakeBox plan is said to cover two things: every MakeBox tool for GoHighLevel, and every MakeBox plugin for GoHighLevel. On those terms, someone using several of these plugins is covered by the same plan for each of them. The claim appears in the listing for Contact Manager for GoHighLevel, MakeBox AI's contact plugin in the Claude marketplace.